Dmitri builds internal tooling for a freight broker. His colleagues paste web addresses without any prefix, and his browser automation also needs to step back a page or refresh one. He wonders how many different tools of the Claude beta Messages API that will take, and whether bare addresses are acceptable.

One tool covers it all: `navigate`, in the `browser` toolset. It goes to a URL, and it can also go back, go forward or reload in history. The protocol, meaning the leading part such as `https://`, may be left off the URL. When it is omitted, `https://` is the default, so `example.com` is treated as `https://example.com`.

The input type is `BetaBrowserNavigateInput`, carried in a `BetaBrowserNavigateToolUseBlock` with `name: "navigate"`. Dmitri should note that element references from an earlier `read_page` or `find` result become stale after navigation.